**Choosing a user's seat type at provisioning time**

An organization on a legacy Claude Enterprise plan with Chat and Chat + Claude Code seats may want some people to land on Chat and others on Chat + Claude Code as they're added. The automatic assignment for users who come in through JIT or SCIM is the highest seat type available, and Admins and above can change it by hand later in Organization settings > Members. To send users straight to the intended seat type instead, the organization pairs its JIT or SCIM provisioning with Advanced Group Mappings.